**Picking up a Claude Code turn that was cut off**

When a Claude Code session ends mid-turn, the unfinished work can be continued automatically, so that in SDK mode the SDK is spared from re-sending the prompt. The environment variable behind this behavior is `CLAUDE_CODE_RESUME_INTERRUPTED_TURN`, enabled with `1`. An SDK-mode setup that should not continue on its own has two options, removing the variable or setting it to zero:

```bash
export CLAUDE_CODE_RESUME_INTERRUPTED_TURN=0
```